**Q: Once the redraft memo is done, what options does the policy-redraft skill offer me?**

A: The memo from `/regulatory-legal:policy-redraft`, in Anthropic's claude-for-legal repository, closes with five choices. **Apply and get sign-off** means you review the draft, circulate it to the policy owner and take it through your approval process. **Get more info on [X]** is for a change needing more grounding, such as a cite verified or a threshold checked. **Escalate to [owner / GC]** yields a short escalation when the redraft raises something above the policy owner's authority. **Watch and wait** adds a revisit note to the gap tracker if the rule's status is uncertain or the owner is unavailable. **Something else** lets you say what you'd do with it.